To learn whether a stored file has an end date, fetch its metadata from the Claude Files API and leave the `files-api-2025-04-14` beta header off the request, because responses under that header omit expiration data. In the Python SDK:

```python
file = client.files.retrieve_metadata(file_id)
print(file)
```

The result always carries the answer in one field. An RFC 3339 timestamp marks when the file expires, and `null` means it has no expiration. That field is `expires_at`.